One dependency list reviewed as "SaaS" and again as "distributed binary" yields different license obligations, because what a library requires depends on how the software reaches its users. For that reason Claude is told to establish whether code is a SaaS or hosted service, a distributed binary, internal only, or embedded / firmware, and to state the answer in the memo it writes. After the license list itself, no input matters more, according to `oss-review`, the open source compliance skill in the ip-legal plugin of Anthropic's claude-for-legal repository.